The morning after updating Claude Code, Beatriz found that the tools from her homemade file-indexing server were gone. The server's code was untouched, other servers loaded normally, and a warning said that this one had been skipped. She had named it `workspace`.

That name is the problem. MCP (Model Context Protocol) servers supply tools to Claude Code, and each is configured under a name. Claude Code 2.1.128 (May 4, 2026) made `workspace` a reserved server name, and existing servers with that name are skipped with a warning. Beatriz fixes it by renaming the entry in her MCP configuration to something else, such as `file-index`. Running `/mcp` afterward lets her check the result, since the same release made it show the tool count for connected servers.